**Finding who gains from a theme**

Second-order beneficiaries, the ones the market has not yet connected to a theme, are the final target of a five-step research process. It begins with a stated thesis and then maps the value chain, sorting direct winners from indirect ones. Next it distinguishes pure-play exposure from diversified exposure, and judges whether each name is already "priced in" or still under-appreciated. Anthropic's idea-generation skill in anthropics/financial-services calls this process the thematic sweep.